Pressing Ctrl+C makes a developer at a translation-memory vendor nervous. His terminal is running the process that executes a Claude agent's file edits, and a glossary rewrite may be half finished. He has been waiting for the logs to go quiet before stopping it, and is considering a wrapper script to do the watching.

The `ant` CLI worker for self-hosted Claude Managed Agents handles this itself:

```sh
ant beta:worker poll --environment-id env_... --workdir /workspace
```

On SIGINT or SIGTERM, `ant beta:worker poll` drains its in-flight work and then exits cleanly. Ctrl+C sends SIGINT, so it qualifies, as does a process manager that sends SIGTERM. Since draining comes before the exit, the process may not end instantly, and he should let it finish. The clean exit is stated for those two signals only.